Tomás assumed that any sign-in method for his Claude connector would work with any way of addressing the server. His remote MCP server has one address per customer, and he planned to have Anthropic hold his OAuth client.

In a Claude connector listing, the URL option and the authentication type are separate choices, but the URL option restricts which types work:

| Type | Universal URL (one for all) | Multiple URLs (fixed list) | URL pattern (regex) |
| - | - | - | - |
| `oauth_dcr` (Dynamic Client Registration) | Yes | Yes | Yes |
| `oauth_cimd` (Client ID Metadata Document) | Yes | Yes | Yes |
| `oauth_anthropic_creds` (Anthropic-held client) | Yes | Yes | No |
| `custom_connection` (entered at connection time) | Yes | No | Yes |
| `none` | Yes | Yes | Yes |

With a URL pattern, `oauth_anthropic_creds` is ruled out, so Tomás needs another OAuth type. `custom_connection` requires contacting `mcp-review@anthropic.com`.